Devon handles workstation setup for a software consultancy. Three plugin catalogs should be usable in Claude Code: a general one on GitHub, a security tools one on GitHub that must stay on its `v2.0` release, and a catalog file hosted on a company web server. Everything else should be off limits.

The managed-only allowlist `strictKnownMarketplaces` expresses this with one source object per marketplace in `managed-settings.json`:

```json
{
  "strictKnownMarketplaces": [
    { "source": "github", "repo": "acme-corp/approved-plugins" },
    { "source": "github", "repo": "acme-corp/security-tools", "ref": "v2.0" },
    { "source": "url", "url": "https://plugins.example.com/marketplace.json" }
  ]
}
```

The first two entries allow GitHub repositories, and the `ref` field pins the second to `v2.0`. The third allows a hosted `marketplace.json` URL. The list controls what users may add; it doesn't register these marketplaces for them.